Events in the Zoom Video SDK reach an application as callbacks, which the application receives by implementing delegate interfaces. For the main stream of events, the Linux architecture guide in the Zoom plugin for Claude has the developer write a C++ class, create an instance, and pass it to `addListener` on the SDK object. That class, called `MyDelegate` in the registration line here, derives from `IZoomVideoSDKDelegate`.

```cpp
IZoomVideoSDK* video_sdk_obj = CreateZoomVideoSDKObj();
video_sdk_obj->addListener(new MyDelegate());
```